An A/B test is planned for a garden design app: half the users get Claude Fable 5.2 and half get Claude Opus 5.6. In both arms, the assistant should go on suggesting plants while a seasonal growth render runs for minutes. The developer needs one platform that serves both.

Async tools on the Messages API handle the render: declare the wait tool in `tools`, return a `tool_result` block with `status: "running"`, and send the outcome when it's ready. The two models have identical availability for the feature: the Claude API, Claude Models on Google Cloud (Anthropic managed and Google managed), Microsoft Foundry (hosted on Anthropic), Claude Platform on AWS, and Amazon Bedrock (bedrock-runtime). That last one works through InvokeModel only, not Converse, and not in AWS GovCloud.

Neither model appears on the lists for Amazon Bedrock or Microsoft Foundry (hosted on Azure).